With cost per task held equal, which of three Claude models had the highest reasoning pass rate? Anthropic addressed this with a chart published in its changelog. Claude Fable 5 and Claude Opus 4.8 both appeared lower on that chart than Claude Opus 5. The result is Anthropic's own, and it concerns reasoning pass rate specifically when the models spend the same amount per task.